**Who isolates cluster nodes from agent sandboxes**

Node isolation falls to you when you self-host Claude Managed Agents (beta) sandboxes on your own Kubernetes cluster with Anthropic's Helm chart. The reason is that ports opened by the cluster's nodes lie outside what the chart's network policies cover. No cluster type is exempt, and the gap exists in the default egress mode as well as in `fqdnGke`, the host-list mode for Google Kubernetes Engine with Dataplane V2. The install guide for this chart, `cma-sandboxes`, addresses it in "Node isolation you own."